**`default_config` vs `configs` in the agent toolset?**

*Saw both keys on a Claude Managed Agents tool entry. What's the difference? Python.*

`default_config` sets the baseline for the built-in agent toolset, and `configs` holds entries for individual tools, identified by `name`. A common arrangement in the `tools` list of `client.beta.agents.create` uses both:

```python
{
    "type": "agent_toolset_20260401",
    "default_config": {"enabled": True, "permission_policy": {"type": "auto"}},
    "configs": [
        {"name": "web_fetch", "enabled": False},
        {"name": "web_search", "enabled": False},
    ],
}
```

Here the toolset is enabled by default with the `auto` permission policy, while `web_fetch` and `web_search` are switched off one by one. Keep those two off unless the job needs the web. `unrestricted` networking and self-hosted environments do not limit them.